An operations team that repeats the same task or procedure can capture it as a runbook, a document that sets out the steps in order. Anthropic provides a skill for this job that can write a new runbook or revise an existing one. It is named `runbook` and belongs to the Operations plugin. Anyone looking for its text will find it at `operations/skills/runbook/SKILL.md` in the anthropics/knowledge-work-plugins repository on GitHub.